Airline support assistants accept questions in the end customer's own words and can still be non-promptable on Claude Platform, where offerings are classed as promptable or non-promptable by what end customers can do. The reason is limited output. The classification holds when answers are drawn only from the airline's flight data, its policies, and the customer's bookings, when each answer is checked against those sources before display, and when other requests are declined.